**Code review: a Ruby handler that starts Claude Managed Agents sessions**

The submitted change uses the Anthropic Ruby SDK and runs this method on every incoming request:

```ruby
def handle_request(environment_id)
  client = Anthropic::Client.new(api_key: "your-api-key")
  agent = client.beta.agents.create(
    name: "Coding Assistant",
    model: :"claude-opus-5-6",
    system_: "You are a helpful coding assistant."
  )
  client.beta.sessions.create(agent: agent.id, environment_id: environment_id)
end
```

**Keep: the ordering.** A session requires an existing agent, and this code does have one before it calls `client.beta.sessions.create`.

**Keep: `system_:`.** The trailing underscore is correct. The SDK chose it so that `Kernel#system` is not shadowed, and it names `send_(` that way because of `Kernel#send`.

**Change: agent creation per request.** Managed Agents agents are persistent and meant to be created once. Move `client.beta.agents.create` into setup, store the ID, and reuse it. Better still, describe the agent and environment in version-controlled files and sync them with the `ant apply` CLI command, which is the recommended route unless provisioning must happen in code.

**Change: the inline key.** The `api_key:` argument is only for injecting a specific key, and nothing here calls for that. With no arguments, the client resolves `ANTHROPIC_API_KEY`, `ANTHROPIC_AUTH_TOKEN` or an `ant auth login` profile.

Suggested revision:

```ruby
def handle_request(agent_id, environment_id)
  client = Anthropic::Client.new
  client.beta.sessions.create(agent: agent_id, environment_id: environment_id)
end
```